Legal, the data protection officer and Finance were the three internal parties that Claude cleared at one European AI creative platform. Zero data retention contributed to that clearance, and so did the ability to use Claude under a Google Cloud agreement the company already had, running it on Vertex AI. The company was Magnific, which builds its Magnific Agent on Claude.